# Review comments on a pre-archive backup procedure

A team drafted this procedure for its self-hosted Claude Managed Agents server. It applies after an agent is paused, which interrupts the agent's sessions and ends their sandboxes.

```text
1. Archive the suspect session.
2. Mount its /workspace volume read-write.
3. Copy it with a tool that follows symbolic links.
4. Unpack the copy into the team's shared project folder.
```

**Step 1 is in the wrong place.** The agent's pause doesn't shield the volume of an archived session, and the same holds for terminated and deleted sessions. Any of them can lose `/workspace`, the session's file volume, at any time. Archiving is also irreversible. Follow all the steps to stop the sandbox, copy the files, and archive last.

**Step 2 needs a different mount and a volume name.** Mount the volume read-only. The alternative is to copy from the container or pod if it is running. The procedure should also say how to find the volume: look for `<project>-ws-<session-id>` on Docker Compose and `workspace-<sandbox-name>` on Kubernetes.

**Step 3 uses the wrong kind of tool.** The copy must be made with a tool that doesn't follow symbolic links. `tar` is a suitable one.

**A verification step is missing.** Confirm that the copy printed no error, and then list the archive with `tar -tf` to see that the expected files are in it.

**Step 4 needs another destination.** Unpack into an empty folder.

The revised procedure:

```text
1. Follow all the steps to stop the sandbox.
2. Mount the /workspace volume read-only.
3. Copy it with tar.
4. Check for errors, and check the listing from tar -tf.
5. Unpack it in an empty folder.
6. Archive the session.
```

With the built-in roles, only an administrator can do the last step during an administrator's pause.